**Self-Check: True or False on C# Streaming with the Claude API**

Each statement concerns the Claude API C# SDK, where a streamed reply arrives as a series of events. Decide on an answer before reading the explanation.

**1. "Stop reason and usage must be pulled out of the events and merged by hand."**
False. Building the final `Message` is the SDK's job. Content, tool inputs, stop reason and usage all end up in it, and assembling it from deltas (the incremental updates) is to be avoided.

**2. "A program that only wants the finished reply can skip the event loop."**
True. With no per-event handling, this line does the work:

```csharp
Message message = await client.Messages.CreateStreaming(parameters).Aggregate();
```

**3. "Reading a stream a second time replays the events from the first read."**
False. A new request goes out on every pass. A developer chooses either `.Aggregate()` or `.CollectAsync(aggregator)` for a given stream, and the second option is the one that allows events to be handled along the way.

**4. "The same aggregator class serves the regular and beta message clients."**
False. An aggregator is the helper that collects events as they are read, and it comes in two types. `MessageContentAggregator` goes with `client.Messages`, and `BetaMessageContentAggregator` goes with `client.Beta.Messages`.

**5. "`RawMessageStreamEvent` has a method called `TryPickMessageStop`."**
False. The TryPick methods, which test an event for a particular kind, are named without the `Message`/`Raw` prefix. The correct name is `TryPickStop`.